Raw numbers such as 492 tokens and 4.2 tool calls mean little to a colleague reviewing experiments on a Claude-based library catalog assistant, who keeps dividing by the starting values on a calculator.

The status table of the Claude API eval hill-climbing loop (`/claude-api hillclimb`) does that division. It has one row per round, with round 0 as the baseline, and nine columns: round, change (one line), test, train, s/turn, out toks, tool calls, `$/run` and spend. Below the baseline row, out toks, tool calls and `$/run` show a ratio to baseline, and some cells add `(up)` or `(down)`.

| round | change (one line) | test | train | s/turn | out toks | tool calls | $/run | spend |
|---|---|---|---|---|---|---|---|---|
| 0 | baseline | 0.62 | 0.60 | 19.8 | 480 | 3.1 | $2.60 | 2.60 |
| 1 | when-to-search rule | 0.70 | 0.73 | 19.5 | 492 (1.0×) | 4.2 (1.4×) (up) | $2.97 (1.1×) | 9.70 |